**Model, tokens, messages and iterations: what nests where**

Four values configure a typical run of the beta tool runner in the Anthropic Go SDK: the model `"claude-opus-5-6"`, a token limit of `16000`, the conversation, and an iteration setting of `5`. They do not all sit at the same depth. The first three describe the message request and go in an inner struct, and the fourth goes in the outer one.

```go
request := anthropic.BetaMessageNewParams{
    Model:     "claude-opus-5-6",
    MaxTokens: 16000,
    Messages:  messages,
}
runnerParams := anthropic.BetaToolRunnerParams{BetaMessageNewParams: request, MaxIterations: 5}
```

The outer struct is `anthropic.BetaToolRunnerParams`, holding `BetaMessageNewParams` and `MaxIterations` side by side.